Six checks establish that a Claude Enterprise MCP tunnel release is verified: a signature check and a provenance check on each of three artifacts. The tool is cosign, version 3 or later. For the chart, the pair looks like this:

```bash
cosign verify \
  --certificate-identity-regexp '^https://github\.com/anthropics/(mcp-gateway|tunnel)/\.github/workflows/publish\.yml@refs/heads/main$' \
  --certificate-oidc-issuer https://token.actions.githubusercontent.com \
  us-docker.pkg.dev/anthropic-public-registry/charts/tunnel@<chart-digest>

cosign verify-attestation --type slsaprovenance1 \
  --certificate-identity-regexp '^https://github\.com/anthropics/(mcp-gateway|tunnel)/\.github/workflows/publish\.yml@refs/heads/main$' \
  --certificate-oidc-issuer https://token.actions.githubusercontent.com \
  us-docker.pkg.dev/anthropic-public-registry/charts/tunnel@<chart-digest>
```

Repeat both commands, with the same two certificate options, for `us-docker.pkg.dev/anthropic-public-registry/images/tunnel-gateway@<gateway-digest>` and `us-docker.pkg.dev/anthropic-public-registry/images/tunnel-client@<client-digest>`. Digests come from the MCP tunnel releases page.